An escape-room designer has an agent ready to generate and test puzzle logic. Expecting to provision servers first, the developer begins sketching how to start, stop and multiply containers for busy weekends.

Claude Managed Agents takes that work over. Anthropic handles scaling, container lifecycle and work orchestration. What the developer supplies is an environment: a reusable configuration template for spinning up containers in Anthropic's infrastructure. It is mandatory, because a session cannot be created without an `environment_id`.

With the TypeScript SDK, which adds `managed-agents-2026-04-01` automatically, the environment is created through the beta namespace:

```ts
const env = await client.beta.environments.create({
  name: "my_env",
  config: {
    type: "cloud",
    networking: { type: "limited", allow_package_managers: true, allow_mcp_servers: true },
  },
});
```

Since the template is reusable, later puzzle-testing sessions can pass the same `environment_id`.